# How to turn on the live progress pane in the code-modernization plugin

The code-modernization plugin for Claude Code, published in the GitHub repository anthropics/claude-plugins-official, can draw a live pane next to the transcript while its commands run. It works for a system in any language and shows a map of the code, the steps finished so far, each module with how far it has come, and the command to run next.

**1. Start Claude Code with function hooks on.** The pane is built on Claude Code's function hooks, an early-access feature that is off by default. This flag enables them:

```sh
CLAUDE_CODE_ENABLE_FUNCTION_HOOKS=1 claude
```

If you leave the flag out, the pane never loads, and the plugin's commands, agents and workflows behave exactly as they otherwise would.

**2. Note your Claude Code version.** The pane has been run on Claude Code 2.1.280. The plugin's hooks README cautions that the hooks target a feature that may change between releases. The pane's own tests run on the engine's test kit:

```sh
claude plugin test .
```

**3. Read the Next section.** It offers a single command together with the reason it comes next. In a workspace that nobody has started, that command is the front door, `/code-modernization:modernize <name>`, which asks what you want to do and hands you the first step.

**4. Press the button, then Enter.** The **put in prompt** button types the command into the prompt box for you, but it never runs anything; a person has to press Enter. While the brief is still unsigned, the button reads **sign the brief** instead.